Suppose a script clears every GitHub entry from a Claude Tag Bundle and then reports that Claude can reach nothing through that Bundle in Slack. The report may be wrong. Some access never shows up as a list entry, and access to a personal account's repositories is one such case. The write access list (`repositories`) and the read-only list (`read_only_repositories`) are therefore an incomplete picture of what the Bundle holds, whether they have entries or none at all. Both lists come from the Claude Tag API, which is in beta and limited to Claude Enterprise organizations.